**Older Claude models on Bedrock and a tool streaming 400**

Amazon Bedrock deployments of Claude Haiku 4.5, Claude Sonnet 4.0, Claude Sonnet 4.5, Claude Opus 4.5 and Claude Opus 4.6 have answered with a 400 when a request included `eager_input_streaming`. This has happened even though the field is listed for every model on Bedrock. The field belongs to fine-grained tool streaming, which has GA status on Bedrock as well as on Vertex AI, Microsoft Foundry, Claude Platform on AWS and the Claude API.